"Will better wording fix all of these?" asks the developer of a wedding seating-chart app, looking at three goals for a feature that runs on Claude. Explanations should sound warm, each table should be listed in a fixed layout, and the cost per chart should fall.

Anthropic's prompt engineering guide for Claude has a deliberately limited focus: it addresses the success criteria that can be controlled through prompt engineering. It does not claim that every goal yields to a better prompt. The useful move is to sort the list by asking whether the prompt controls each criterion. Goals that depend on what Claude is told belong with the guide, whose techniques are collected in "Prompting best practices". For the cost goal, the developer should also consider another route, since picking a different model sometimes improves cost and latency more easily.